**A pairing session on an unexpected answer**

Noor had enabled the `fallbacks` field on requests to `claude-fable-5-1` through the Claude API and asked Tomás to look at a response she couldn't explain.

"Remind me what the field does," he said.

"It turns on server-side fallback. That's a beta. If a safety classifier refuses the request, the API retries on another model and I get one response back. It doesn't work for batch requests or on Microsoft Foundry, but this was an ordinary Claude API call."

"Then the response records what happened. Start with `usage.iterations`. Each model that ran is listed there, in the order it ran."

She found two entries. "So two models ran. Why was the first attempt refused?"

"Look at the `fallback` blocks for that. They give the category of each refusal. You need both pieces: one for the sequence of models, the other for the reasons."

"And if I want to pick a different fallback model?"

"Check what's permitted first. Retrieve your model and read `allowed_fallback_models`:"

```text
GET /v1/models/claude-fable-5-1
```

"Send the beta on that retrieval, `server-side-fallback-2026-07-01`, to see the list. An entry outside it comes back as a 400 `invalid_request_error` saying it's not a valid fallback target."

Noor asked what to do if a response still made no sense after all that.

"Write to support with two things," Tomás said. "The request ID of the call, and the `stop_details` from its response."